A fitness-coaching backend written in Java lets members chat back and forth while they adjust a training plan. Its developer began writing a class that sends only the latest message, tracks response IDs and falls back to the whole history on errors.

That class already exists for the Claude API. The Java SDK, from release 3.2.0, includes a helper for message threads, the beta Messages API feature that stores a conversation server-side for a short time. It is built from `ThreadCreateParams`, and each member message goes through `send`:

```java
var thread = client.beta().messages().thread(ThreadCreateParams.builder()...build());
thread.send("...");
```

The helper attaches the `message-threads-2026-08-12` header, omits `system` and `tools` from continue requests, and replays the conversation once on `thread_not_found`, `thread_already_continued` or `thread_continue_in_flight`. Its history lives only in memory, so chats that must outlive the process need a separate copy.